The `cold-start-interview` skill of Anthropic's ip-legal plugin closes with a summary and proposed next steps. Claude is told to say that the practice profile is written and to ask, "What did I get wrong?" It then offers a test: "Want to throw a proposed mark at clearance, or see what's coming up on the portfolio register?" If an IP management system is connected, the skill also has Claude offer to bulk-load the register and surface upcoming renewals.